Bundler is involved at both ends of the Ruby quickstart for the Claude API: it sets the project up and it starts the program. Setup comes first, in a new folder:

```bash
mkdir claude-quickstart && cd claude-quickstart
bundle init
bundle add anthropic
```

That installs the Anthropic Ruby SDK, which the script then pulls in on its first line with `require "anthropic"`. After the code is saved as `quickstart.rb`, execution goes through Bundler too:

```bash
bundle exec ruby quickstart.rb
```